Two variants exist for using Claude on Google Cloud, labeled Anthropic managed and Google managed, and both go by the name Claude Models on Google Cloud. A developer comparing them for direct model prompting finds the same coverage in both: every Claude model is supported. The interface that both variants offer for this is the Messages API.